**File extensions supported by kotlin-lsp**

kotlin-lsp, the Kotlin language server plugin for Claude Code in Anthropic's `claude-plugins-official` repository, lists two supported file extensions:

```
.kt
.kts
```

In Kotlin files, Claude Code can use go-to-definition, find references, hover information, and diagnostics, provided that the plugin is enabled and the `kotlin-lsp` executable is on the `PATH`.